**Confirming that every agent saw the team clock**

A run's own log is enough to confirm that the shared clock reached each agent, with no further model call. In the Claude Cookbook's Python notebook "Multi-agent teams under latency pressure and budgets" (September 18, 2026), one reader lists clock stamps per agent in sequence, as in this smoke-test output:

```text
lead     [elapsed 0s] -> [elapsed 4s] -> [elapsed 5s] -> [elapsed 6s]
```

That reader is `show_clock_lines(result)`, and it reports "No agent was shown a clock in this run." for a clockless run. To view the lead's and first helper's opening messages with their clock lines, including the closing time-matters sentence under pressure, call `show_first_prompts(result)`.